**Q: I'm writing my first CLAUDE.md for our repo and I'm staring at a blank file. Has Anthropic shown an example of how a project-level one can be laid out?**

Yes. The appendix of Anthropic's guide "Scaling agentic coding across your organization" includes an example project-level CLAUDE.md for a sample project, a cloud task scheduler. It has a title line and four Markdown headings:

```markdown
# Project Feline - Cloud Task Scheduler

## Development Environment
## Claude Code Guidelines
## Architecture Notes
## Current Sprint Focus
```

Each heading is followed by a short bullet list. Development Environment covers tooling and setup, Claude Code Guidelines lists project rules such as running tests before committing, Architecture Notes records design facts and constraints, and Current Sprint Focus states what the team is building now. The details under each heading belong to the sample project.